A knitting pattern helper should read the pattern link that a crafter shares and anything returned by the shop's own catalog tool. It should not follow further links found in earlier search or fetch results.

The optional `url_sources` parameter on the Claude Messages API's web fetch tool sets where fetchable URLs may come from. It has one key per source: `user_input` for user messages, `client_tool_results` for results of tools the app runs, and `server_tool_results` for previous web search or web fetch results. Each key defaults to `{"type": "all"}`, so only the unwanted source needs an entry:

```json
{
  "type": "web_fetch_20250910",
  "name": "web_fetch",
  "url_sources": { "server_tool_results": { "type": "none" } }
}
```

No version change is needed. The parameter works with `web_fetch_20250910`, `web_fetch_20260209`, `web_fetch_20260309`, and `web_fetch_20260318`.